An insurance company is bringing in seasonal claims processors, and the admin wants them to start with nothing in Claude and receive only what their team is granted. The User, Admin, and Owner roles include built-in permissions, so none of them gives that blank start.

The Custom role on Claude Enterprise plans does. A member whose role is set to Custom has no default capabilities or permissions. Access comes entirely from the custom roles assigned to the groups that the member belongs to. The admin creates a custom role for claims work, assigns it to a Claims group, adds the processors, and sets their role to Custom.

Group membership then matters completely. A Custom member who is in no groups, or whose groups have no custom roles assigned, has no permissions, can't access any products, and lands on the settings page at sign-in.